More than 2.3 million verified nonprofits make up the database that one Claude marketplace plugin draws on, by the count given in its listing. The database belongs to Benevity, and the plugin that searches it is also named Benevity. A Claude user looking for a trusted cause to support with a donation or with volunteer work runs that search against this set of organizations.